**`terminalSequence` in Claude Code hook output**

`terminalSequence` is a JSON output field through which a Claude Code hook hands over a terminal escape sequence, such as a desktop notification, window title, or bell. Claude Code emits the sequence on the hook's behalf through its own terminal write path. The field exists because hooks run without a controlling terminal, so writing escape sequences directly to `/dev/tty` fails. It is race-free and works on Windows, where there is no `/dev/tty`. Only allowlisted sequences are accepted.